The numbers in Elena's workbook are right, but her vice president sends it back with the note that it looks messy. It has boxes around every cell, mixed fonts and headers that scroll out of view. The datapack-builder skill in the investment-banking plugin of Anthropic's financial-services GitHub repository defines the look of a data pack, an Excel workbook meant for investment committee review, in the professional standards part of its final delivery checklist.

Headers are bold and left-aligned, and numbers are right-aligned. Sub-items are indented consistently by 2 spaces. A single underline goes above subtotals, and a double underline goes below final totals. Panes are frozen on the headers, one consistent font runs throughout, and borders are minimal, used only for structure. By that standard Elena strips the boxes, settles on one font and freezes the header panes.